An investment research tool has a button that should produce a valuation spreadsheet for Costco, checked against the firm's modeling standards. The developer already has an agent and an environment set up and needs the Python code behind the button.

An outcome in Claude Managed Agents (beta) fits, because the job is one deliverable. An outcome pairs a task with a rubric, and a grader scores each iteration. The Python SDK pattern takes two calls:

```python
session = client.beta.sessions.create(
    agent=AGENT_ID,
    environment_id=ENVIRONMENT_ID,
    async_tools={"type": "enabled"},
    title="Financial analysis on Costco",
)

client.beta.sessions.events.send(
    session_id=session.id,
    events=[
        {
            "type": "user.define_outcome",
            "description": "Build a DCF model for Costco in .xlsx",
            "rubric": {"type": "text", "content": RUBRIC_MD},
            "max_iterations": 5,
        }
    ],
)
```

`RUBRIC_MD` holds the standards as Markdown criteria. Setting `max_iterations` to 5 raises the cap from its default of 3. The agent starts on receipt of the event.